`maxTokens` and `MaxTokens` are SDK spellings of the output cap that Python code writes as `max_tokens`. The Java and PHP SDKs use `maxTokens`; the C# and Go SDKs use `MaxTokens`. Whatever its spelling, it is the value that extended output (beta) on the Message Batches API lets a request raise from 128,000 to 300,000 when the `output-300k-2026-03-24` header is sent and the model has a batches ceiling in the output limits table.